**Requests fail or hang after upgrading Claude apps gateway to v2.1.354 or later**

An upgrade of Claude apps gateway to v2.1.354 or later can leave requests hanging or failing with `all upstreams failed` in the log. Errors such as `EPROTO: The TLS handshake failed` or `ECONNRESET: The socket connection was closed unexpectedly` may come just before it. These versions use P-384 where earlier ones used X25519 for the TLS key exchange, and the trouble starts when a proxy or upstream drops or disregards such connections. Going back to X25519 takes one entry in the gateway's environment, `CLAUDE_GATEWAY_KEY_EXCHANGES`:

```
CLAUDE_GATEWAY_KEY_EXCHANGES=X25519MLKEM768:X25519:P-256:P-384:MLKEM1024
```